**`option.WithoutOpenTelemetry()` and its counterparts**

`option.WithoutOpenTelemetry()` disables OpenTelemetry spans for a client in the Anthropic Go SDK. Rust expresses the same thing as `.open_telemetry(false)`, and Python passes `False` to the constructor:

```python
quiet_client = Anthropic(open_telemetry=False)
```

From the environment, `ANTHROPIC_OPEN_TELEMETRY=false` does it without code. Spans are on by default in the Anthropic SDK, so one of these is needed to switch them off. A common case for silencing one client is that some other library traces the SDK already.